# Troubleshooting: a Claude Code search comes back empty

**Symptom.** You know a string is in your project, but the search that Claude ran found nothing. Identify which tool ran, then work through the matching cause.

**`grep` in the Bash tool.** On macOS, Linux, and WSL, `grep` in Claude's shell is by default an embedded `ugrep`, and its recursive searches leave out binary files and gitignored files. Ask Claude to use `command grep -ra`, which runs the system `grep`.

**The Grep tool and a gitignored file.** Grep, the content-search tool, respects `.gitignore`. It searches an ignored file when Claude passes that file's path directly. The Glob tool, which matches file names, works the other way: it finds gitignored files unless `CLAUDE_CODE_GLOB_NO_IGNORE=false` was set before launch.

**Unescaped metacharacters.** Grep uses ripgrep's regex syntax, so Go's `interface{}` requires the pattern `interface\{\}`. If ripgrep rejects the pattern, glob, or file type, the result is an error carrying ripgrep's diagnostic, and Claude can correct the input and search again.

**`No entries at this offset`.** This message comes from `content` mode and means that the pattern has matches but `offset` points past the last one. Resetting or widening the offset resolves it.

**Paths but no lines.** The default mode, `files_with_matches`, omits line content. Use `content` for lines or `count` for tallies.

**You approved the path, so it seemed to exist.** Permission for Grep and Glob calls is decided before the existence check. A missing `path` outside the working directories still goes through the read-permission check.